A developer at a solar-panel installer runs several agents from one server: quoting, permits, and crew dispatch. She asks whether Anthropic can tell their model usage apart, or whether she has to tag requests herself.

When the Claude API is the inference provider, a self-hosted Claude Managed Agents server already adds up to three headers to each model call:

- `anthropic-managed-agents-session-id`: the ID of the session that the call serves
- `anthropic-managed-agents-agent-id`: the ID of that session's agent
- `anthropic-managed-agents-environment-id`: the ID of that session's environment

With them, Anthropic can attribute usage to a session, an agent, or an environment. Her server generates the IDs. They contain no name and no content, so the word "permits" doesn't appear in them, but each one encodes the time when the server created it. No setting turns the headers off. Under any other inference provider, the server never sends them.